**`gen_ai.conversation.id`: group, then sort**

`gen_ai.conversation.id` carries the session thread ID on the OpenTelemetry spans of Claude Managed Agents. Using it takes two steps. Group spans by the attribute, which gives the spans of one thread, then sort that group by start time so the thread reads as a transcript. A session can have several threads when multiagent orchestration is on, so a group represents one thread and not necessarily the whole session.